**Q: My manager wants to know why research, of all things, is a good fit for an AI agent. How would you explain it, and does it apply beyond web searches?**

Two reasons make research an ideal job for an agent built with the Claude Agent SDK. First, the question doesn't contain its own answer, so the agent has to interact with outside systems such as search engines, databases and APIs. Second, you can't fix the workflow in advance. Whether to look up company financials or regulatory filings depends on what the agent learns about the business model.

The same pattern suits any task where the needed information isn't available upfront, including competitive analysis, technical troubleshooting, investment research and literature reviews.